One of the five MCP tool servers in a bioinformatics lab's Claude Code setup is a slow HTTP service that aligns sequences and says nothing for up to ten minutes. Its calls keep aborting. The lab's engineer considered loosening the limit on silence for everything, but she wants the other four servers to keep failing quickly.

A per-server `timeout` in `.mcp.json` fits this case. Claude Code aborts an MCP tool call once the server has sent no response and no progress notification for the length of its idle window. That window defaults to 300000 ms for network servers and is otherwise governed by `CLAUDE_CODE_MCP_TOOL_IDLE_TIMEOUT` (v2.1.187 or later). When a server's own `timeout` is at least 1000, Claude Code raises that server's idle window to at least the `timeout` value. Setting `timeout` to `900000` on the alignment server gives it 15 minutes of allowed silence.